Managed settings is the page in the claude.ai console where Claude Code server-managed settings are configured. These are the settings that Anthropic's servers deliver centrally to an organization's Claude Code clients. The path is Organization settings > Claude Code > Managed settings, and the direct address is https://claude.ai/admin-settings/claude-code. In a Team or Enterprise organization, anyone whom the page tells that they don't have access should ask an Owner or Primary Owner to make the change.